Web Search is a toggle in the chat bar of the Claude app that lets Claude look up information online. For a research task such as comparing travel destinations, it should be turned on before the task starts. The exception is the new Claude experience, which has no web search toggle at all. In that version, Claude searches the web when doing so helps, so the user has no switch to set.